**Q: If I tell Claude for Manufacturing during setup that we use NetSuite, what happens next, and what if it isn't connected yet?**

Oracle NetSuite is one of four supported connectors, with Microsoft 365, Infor M3 and Autodesk Fusion, so Step 1 of the onboarding skill has Claude test it and report what it actually returns for your account instead of assuming the standard schema. Because it is an ERP, Claude also checks the record types the plugin uses and asks the scope, revision, cost-field and work-order questions in `reference/erp-scope.md`.

If the connector is not live, Claude gives the setup steps by quoting its row in the `known-systems.md` setup-steps table word for word. That table is the only place the steps are written, and Claude is told never to improvise one.